**Building article links from Claude's citations**

A link beside Claude's answer needs two things: an address and a label. A gardening website that sends its how-to articles to the Claude API as `search_result` blocks, with citations enabled and each web address as the source, gets both back for every article Claude used. They arrive in citations of type `search_result_location`, inside the `citations` list of the answer's text blocks. The address to link to is the citation's `source`, and the text to display is its `title`.